# Design note: how a Claude Code plugin's contents affect its usage signals

What an author bundles into a Claude Code plugin, and how the plugin reaches users, determines which usage signals mean anything. The signal most affected is the **Not used recently** header on the **Installed** tab of `/plugin`, which groups idle marketplace plugins.

**Passive components.** A plugin that includes a theme, output style, monitor, or workflow never lands under that header, because such components are in use without a tracked invocation. Adding a theme to a plugin full of skills therefore removes this signal, and the header's absence says nothing about whether the skills run.

**Delivery method.** The header also never appears for a plugin loaded with `--plugin-dir` or from a skills directory, enabled through managed settings, or mounted from a seed directory. A user who marks the plugin as a favorite exempts it as well.

**Language servers.** Delivering diagnostics or answering a code navigation request counts as use. An LSP plugin, one that provides a language server, stays out of the unused group as long as its server is active in the user's sessions.

**Other signals to ask users for.** Two commands at the Claude Code prompt look at different data:

- `/skill-doctor` reports cost and usage frequency for each skill, plugin skills among them, and flags those present in Claude's skill listing that have never been invoked. Interactive sessions show the report in the `/plugin` manager's **Stats** tab.
- `/usage` attributes recent usage to skills, subagents, plugins, and MCP servers, each as a share of the total. This breakdown is available on Pro, Max, Ultra, Team, and Enterprise plans.